A hospital procurement officer tries to add Claude to Outlook on her work account and is blocked from installing it. A colleague in another organization got it installed, but found that sorting his unread mail and checking other people's availability did not work.

Both cases can come down to permissions for Claude for Outlook. For installation, an organization's Microsoft 365 administrator may need to let users install store add-ins, or deploy Claude for Outlook for them, so the procurement officer should ask her administrator for one of the two.

Her colleague's symptom points to a separate step. Features that look beyond the open email, such as triage, search, and free/busy lookups, also need a one-time approval to read the mailbox. In some organizations only an administrator can give that approval, so he may have to request it even though the add-in is installed.